**Q: When I hand it a file, what does instrument-data-to-allotrope look for to decide that it's plate reader data, or an ELISA run?**

Each has its own auto-detection pattern, which the skill uses when it attempts to identify the instrument type from file contents. For plate readers in general, the pattern is well identifiers in the A1-H12 form, columns named "Plate", "Well" and "Sample", and a block-based structure with metadata headers. For ELISA files, the pattern is standard curve data with concentrations, OD/absorbance readings, and a classification of entries as sample, blank or standard. The skill is part of the Bio-Research plugin in Anthropic's knowledge-work-plugins repository and converts instrument data that maps to an Allotrope schema.